**What would 10 million input and 2 million output tokens cost on Claude Fable 5.2 in each mode?**

*No caching, just a rough estimate.*

Rates are in USD per million tokens, and Claude Mythos 5.2 has the same ones.

* **Batch processing:** $4 input and $20 output, so $40 + $40 = $80.
* **Standard:** $8 input and $40 output, so $80 + $80 = $160.
* **Fast mode:** $16 input and $80 output, so $160 + $160 = $320.

For these two models, batch processing is half the standard rate and fast mode is double it. Tool pricing and data residency pricing aren't part of this estimate.